**Following an expense through Brex's Claude-powered platform**

Anthropic's case study of Brex, a financial platform that runs Claude in Amazon Bedrock, describes four capabilities for spend management. They can be read as stages in the life of an expense.

1. **The finance team supplies the policy.** With AI-powered policy interpretation, finance staff upload their policy documents straight into the system. The AI interprets the documents, so nobody has to convert the policy into technical rules or decision trees.

2. **The employee gets guidance before spending.** Contextual policy guidance presents the relevant policy information ahead of a purchase, in place of flagging a violation afterward. David Horn, who leads AI at Brex, gave the reasoning: "Let's be honest—almost no one reads their company's spend policy from cover to cover." He said the goal is for employees to spend with confidence without needing to be a finance expert.

3. **The expense is categorized in the background.** Conversational expense submission draws on contextual information such as calendar events, location data and spending patterns. From these it categorizes the expense and applies compliance rules automatically, and the employee does not enter anything manually.

4. **Finance reviews it in an AI-first workbench.** Intelligent expense auditing proactively groups related expenses, flags policy concerns, and gives the reviewing finance professional an explanation along with a recommended action.